**`gen_ai.response.model` and the other response attributes**

`gen_ai.response.model` is one of four response attributes on the OpenTelemetry span that the Anthropic Python SDK emits for a Messages API call (beta; names can change between versions). It names the model in the response, and it differs from `gen_ai.request.model` when you passed an alias or when a fallback model served the request. The other three are `gen_ai.response.id`, which is the message's `msg_` ID, `anthropic.message.stop_reason`, with values such as `end_turn`, and `anthropic.response.service_tier`, with values such as `standard`.